A member who shows no saved instructions in Compliance API results may in fact have some. If the member was included in a domain claim, or began moving data from a personal account into an organization, the instructions may be withheld, since some members in those groups are affected. Saving fresh instructions later doesn't make them appear. This behavior dates from January 5, 2027 and belongs to the Compliance API's user preferences endpoint, which is in beta.